A podcast studio runs its show-notes generator on several Claude models, Claude Sonnet 5 among them. Planning next year's engineering work, the developer needs to know how long each model will remain available. Until now he has tracked this with calendar reminders based on half-remembered announcements.

One Claude Platform page covers the whole set: "Model deprecations", at https://platform.claude.com/docs/en/about-claude/model-deprecations. It gives the lifecycle status and retirement commitments for every Claude model, so he can check each model the studio uses in a single place. Claude Sonnet 5 (`claude-sonnet-5`), for example, has the status Active (legacy), and its retirement will come no sooner than June 30, 2027. The model is still available, though Anthropic suggests considering a migration to Claude Sonnet 5.6, the current Sonnet model.